**Upgraded from Claude Fable 5 to 5.1 and my extraction call with `tool_choice` set to `any` now fails. Anything else waiting for me?**

That failure is expected: on `claude-fable-5-1`, forced tool use (`tool_choice` `any` or `tool`) returns a 400. Two more breaking changes come with it.

Thinking blocks are bound to the producing model. Besides Claude Fable 5.1 itself, only Claude Mythos 5.1, Claude Fable 5.2 and Claude Mythos 5.2 read them, and other models drop them. Editing earlier turns also invalidates thinking blocks.

The rest of Claude Fable 5's surface is kept: thinking always on, no prefill, no sampling parameters, the `refusal` stop reason, a 512-token cache minimum and the same tokenizer. Context is 1M by default and max output is 128K.